On a whiteboard at a marina-booking startup, four ideas for cutting Claude API spend are written in the order people thought of them: drop a model tier, add prompt caching, lower `effort`, batch the overnight summaries. The developer writing the cost-optimization report must number the diffs.

The "Proposed changes" section numbers diffs in application order: free wins first, then effort and budgets, then model changes. Free wins such as caching and batch processing lower spend without lowering output quality. Effort, budgets and model choice exchange cost for intelligence, and overshooting on them costs quality, so they come later. Her numbering becomes:

1. Prompt caching
2. Batch processing for overnight summaries
3. Lower `effort`
4. Drop a model tier

The model change is numbered last even if it has the highest savings ceiling on the ranked shortlist.